**Token retry, original prompt only, no assistant blocks. Which `container` value?**

Send `container` just as the turn's first request did. In Resumable Messages (beta on the Claude API, header `resumption-2026-10-08`), a retry that carries the refusal token but has none of the turn's complete blocks in `messages` makes the other model begin the turn again instead of taking it over. The same thing happens when the refusal came before any block completed.

A fresh start has two other consequences. Server tools can run again, so plan for calls being repeated. And the blocks from the earlier attempt are no longer part of the turn, so discard them.